**What's the Bedrock URL for seeing what's in a memory store?**

In the Claude API beta on Amazon Bedrock, you call the List Memories endpoint with a GET request:

```
GET /anthropic/v1/memory_stores/{memory_store_id}/memories
```

A memory store is the container that holds memories, and each call targets exactly one store, the one whose ID you put in the path. The response does not hand over the whole store at once. It returns a single page of results in a `data` array, together with a `next_page` value that you use to request the following page. On Bedrock the path begins with `/anthropic/v1/`, and the host in the example request is `bedrock.$AWS_REGION.amazonaws.com`.